The session tags error is a 503 `overloaded_error` that the Compliance API local session endpoints return when they cannot read a session's tags:

```text
The tags of one or more sessions can't be read right now. Try again after the number of seconds in the `Retry-After` header.
```

Retry with exponential backoff, and wait at least the number of seconds given in the `retry-after` header. Do not advance the `page` cursor. Local sessions are sessions that run on users' machines.